A transport failure in the Anthropic C# SDK is one the client treats as retryable; the original `HttpRequestException` is wrapped and surfaced as `AnthropicIOException`. A different situation occurs when a stream from the Claude API is otherwise successful but delivers an `error` event inside it. For that in-stream error, anthropics/anthropic-sdk-csharp has a separate exception type, `AnthropicSseException`.